A message blocked by an organization's AI security server on claude.ai remains in the conversation. The reason is that each Claude product stores prompts and responses by its own data retention rules, regardless of whether hooks are enabled. The blocking feature, Inference hooks for Claude Enterprise, holds no prompt or response content of its own. What it does save is the organization's hook configuration plus activity metadata, including request identifiers, timestamps and verdicts.